**Harness plugin for Claude: CI/CD only, right?**

No, its stated scope is wider. The Claude marketplace listing for the Harness plugin names four areas, CI/CD, GitOps, security and FinOps, and says that numerous resource types across them are available "all through conversation." It gives no exact count of those resource types. The listing's example requests also go beyond builds and deployments: besides shipping a build or tracing a failed deployment, it mentions toggling a feature flag and checking cloud costs.